Claude Tag session transcripts are transcripts of sessions in the cloud, available through the Compliance API. They have no default retention period, and your organization controls how long they last. Three actions delete them: removing a channel, deleting the channel in Slack, or disconnecting a Slack workspace. The Compliance API cannot return them afterward. If they must be retained, export them to your own archive as you ingest them.